**Eight tools from one entry**

An agent on Claude Managed Agents does not need a separate `tools` entry for each of `bash`, `read`, `write`, `edit`, `glob`, and `grep`, or for the two web tools, `web_fetch` and `web_search`. All eight arrive together as one set. In the Python `tools` list for the agent, the entry that supplies them has its `type` set to `agent_toolset_20260401`.